A software engineer says in her interview that the disputed remarks were made at a team meeting, but no invitation for that meeting has appeared among the files that the company's lawyer has collected. The lawyer needs the missing item recorded somewhere so it gets chased.

Anthropic's claude-for-legal repository handles this in the internal-investigation skill of its employment-legal plugin. The last of the skill's seven pull criteria covers a document type that prior accounts mentioned but that has not yet appeared in the document set, and the skill's own example is a meeting mentioned in an interview with no calendar invite reviewed. Claude is told to log such an item as an evidentiary gap, not as a surfaced document. Gaps are kept in the matter's `log.yaml`, and the report after each batch counts the new ones identified.